Preparing an internal overview, a chief of staff needs to see what the company has on record: its people and their groups, its devices, its policies and more. He already knows his Claude integration can list suppliers and evidence, and he asks what else it can enumerate.

Apart from its evidence and vendor list tools, the Drata plugin in the Claude marketplace has seven more list tools. Drata_listPersonnel and Drata_listPersonnelGroups cover personnel and personnel groups. Drata_listDevices covers devices, and Drata_listPolicies covers policies. The remaining three are Drata_listRequirements, Drata_listRiskRegisters and Drata_listWorkspaces, for requirements, risk registers and workspaces. Added to the two evidence list tools and three vendor list tools, these seven bring the count to twelve, half of the plugin's 24 tools. The full set of names appears at claude.com/marketplace/plugins/drata.